**Q: I figured a drip campaign from the Marketing plugin sends everyone the same emails in the same order. Is that how it works?**

Not necessarily. The email-sequence skill in the Marketing plugin, part of Anthropic's knowledge-work-plugins repository, has Claude define branching conditions, which are alternate paths based on engagement. The skill offers two examples:

- "If opened email 2 but did not click CTA, send email 2b (softer re-ask) instead of email 3"
- "If clicked CTA in email 1, skip email 2 and go directly to email 3"

CTA means call to action. In the first example, a recipient who opened without clicking gets a gentler repeat of the ask. In the second, a recipient who already clicked moves ahead by one email.